# Short answers about data in the Claude prompt cache

**Is prompt caching compatible with ZDR (zero data retention)?**
Yes. It is ZDR eligible in both forms: automatic caching, set with a top-level `cache_control` field, and explicit caching, set with `cache_control` on content blocks. Restrictions apply to Covered Models.

**Does Anthropic keep the text of a cached prompt?**
The raw text of prompts and of Claude's responses is not stored. The exceptions are when a model's own data retention requirements apply, and when storage is needed to comply with law or combat misuse.

**What does the cache hold, then?**
It holds KV (key-value) cache representations and cryptographic hashes of the cached content. Both exist in memory only, with nothing stored at rest.

**When does an entry disappear?**
Standard entries last a minimum of 5 minutes and extended entries a minimum of 1 hour. Deletion follows promptly after that, though not at the exact instant the lifetime ends.

**Can an application purge an entry early?**
No manual clearing exists. A cached prefix expires by itself once it has been inactive for at least 5 minutes.

**Could another company hit my cache by sending the same prompt?**
No. Caches never cross organization boundaries, identical prompts included. On some platforms, workspaces within one organization are isolated from each other too.

**What decides which requests can read an entry?**
The cache key is a cryptographic hash of the prompt up to the cache control point, which restricts access to requests with an identical prompt.

**Are some parts of a prompt unsafe to mark?**
No, `cache_control` is safe anywhere in a prompt. Position affects only whether reads happen, which requires the marker to end a stable prefix.